The Bot Endpoint URL is the address to which Zoom sends Team Chat webhooks, and setting it up is a one-time job in two steps, according to the webhook guide in the Zoom plugin for Claude. First, the developer configures it in Zoom Marketplace. The guide gives an ngrok HTTPS address for development and the developer's own domain for production:

```
Development: https://abc123.ngrok.io/webhook
Production: https://yourdomain.com/webhook
```

Second, the endpoint is verified: Zoom sends a validation request when the URL is saved.